**My report groups Claude Academy enrollments by course name, and one group now has no name at all. What should I group on?**

Group on `course_id`. In an Academy Enrollment returned by the List Academy Enrollments endpoint (`GET /v1/organizations/academy/enrollments`, Claude Enterprise organizations only), `course_id` is a string that identifies the course and has the `acco_` prefix, such as `acco_tk9do23ky8ac`.

`course_title` is the course's current title, in English, for example `Claude Code 101`. It is null when the course is no longer offered to your organization, which explains the nameless group. Use the title as a display label, and give the report a fallback such as the `course_id` for null titles.